**Delays under `codeSessionRetentionIncludeSshAndWsl`**

`codeSessionRetentionIncludeSshAndWsl` (Claude Desktop 18.19841.0 or later) makes Claude Desktop on third-party (3P) delete idle SSH and WSL Code sessions, but some conditions delay the deletion. In a session on an SSH host, a background command or scheduled task that the app knows of delays it, and so does a message waiting to be sent. A Claude Code process that the app can't end also delays it, whether because the host isn't connected or because the session is in WSL. The delay usually lasts until the session has been idle for the `codeSessionRetentionDays` period plus 37 days, and then the app deletes the session anyway.